**Where the project and workspace go on Google Cloud**

Nadia, a platform engineer at a game studio, reaches Claude through Google Cloud (Anthropic managed). She needs the record of one execution of a deployed moderation agent and cannot tell where her project and workspace belong in the request.

For the beta Get Deployment Run endpoint of Managed Agents, both go in the URL, ahead of `/invoke/v1/deployment_runs/` and the run's identifier. A deployment run is the record of a single deployment execution. Authentication uses a gcloud access token:

```bash
curl https://claude.googleapis.com/v1/projects/$ANTHROPIC_GOOGLE_CLOUD_PROJECT/locations/global/workspaces/$ANTHROPIC_GOOGLE_CLOUD_WORKSPACE_ID/invoke/v1/deployment_runs/$DEPLOYMENT_RUN_ID \
    -H 'anthropic-version: 2026-10-21' \
    -H 'anthropic-beta: managed-agents-2026-04-01' \
    -H "Authorization: Bearer $(gcloud auth application-default print-access-token)"
```

The host is `claude.googleapis.com` and the location segment is `global`. Nadia sets the three environment variables, and the shell fills the bearer token with the output of `gcloud auth application-default print-access-token`.